`unix:///run/swa-agent/api.sock` is the Idira Secure Workload Access (SWA) Agent address for token providers on virtual machines and bare-metal hosts. A token provider is a function that fetches the JWT-SVID (identity token) for the Anthropic SDK.

```bash
export SPIFFE_ENDPOINT_SOCKET="unix:///run/swa-agent/api.sock"
```

Kubernetes uses a different value, `unix:///tmp/swa-agent/public/api.sock`. Limit which processes on the host can reach the socket, because fetching the workload's JWT-SVID is enough to call the Claude API as the workload.